Counsel for a property management company is handling two slip-and-fall suits, one in California and one in New York, and wants to know whether the same checklist of proof fits both. The claim-chart skill in the litigation-legal plugin of Anthropic's claude-for-legal GitHub repository starts both from one baseline and then adjusts by state.

Its negligence baseline has 4 elements: duty, breach, causation and damages, citing Restatement (Second) of Torts § 281. For the California matter, the skill follows the formulation in CACI No. 400, California's pattern jury instruction, and adds negligence per se under CACI 418 when that applies. For the New York matter, it follows PJI 2:10, the New York pattern instruction, which the skill notes uses slightly different language on proximate cause. Because elements and pattern-instruction wording vary by jurisdiction, the lawyer ends up with two charts, each tracking its own state's language.